**If I put a permission policy on my custom tool, the platform blocks bad calls for me, right?**

My app currently runs every custom tool call it receives from Claude Managed Agents.

**Answer:** Change the app before you add the policy. In Claude Managed Agents (beta), your application executes custom tools itself. If it ignores each call's outcome, it can run calls that were denied or are still waiting for approval. Read `evaluated_permission` first: run on `allow`, skip on `deny`, and on `ask` run only after approving.

Update to the latest SDK version first too, since older tool runners and environment workers can run denied calls. Those in Python SDK 2.16.0, TypeScript SDK 1.16.0, Go SDK 2.17.0, and later handle this logic, though your application still sends the confirmation for an `ask` call.